**Q: Railway plugin for Claude Code: which databases and infrastructure features does it support?**

Four data stores are named in the plugin's marketplace listing: Postgres, Redis, MySQL and MongoDB. For object storage, the Railway plugin supports S3-compatible storage buckets. On the networking side it supports custom domains and private networking, and it also supports multi-region deployments. Several of these appear in the listing's example prompts for Claude Code, including "Create a new Postgres database for my project", "Add a Redis cache to my project", "Set up a custom domain for my frontend" and "Create an S3 bucket in the Amsterdam region".